# How to troubleshoot missing camera, microphone or video in a Zoom Video SDK web app

The Zoom Video SDK for Web lets developers build custom video applications in the browser on Zoom's infrastructure. The partner-built Zoom plugin for Claude, kept in the anthropics/knowledge-work-plugins repository, includes a web reference for this SDK. The steps below draw on its troubleshooting notes and compatibility table.

**Step 1: Confirm the browser version.** The plugin's compatibility table lists both video and audio as supported from Chrome 80, Firefox 75, Safari 14 and Edge 80 onward.

**Step 2: Consider the three device causes.** When the camera or microphone does not work, the reference names three possibilities. The browser permission may have been denied, another app may be using the device, or the machine may have no such hardware available.

**Step 3: Apply the device fixes.** Look at the browser's permissions under Settings → Privacy → Camera/Microphone. Close any other application that is using the camera or microphone. Trying a different browser is the third suggested remedy.

**Step 4: Check the call order in the code.** Video that never appears and raises no error is a silent failure, and the reference gives it a cause in the code: `getMediaStream()` was called before `join()` had completed. The SDK has a strict lifecycle, and the remedy is to follow its order exactly:

```javascript
import ZoomVideo from '@zoom/videosdk';

const client = ZoomVideo.createClient();
await client.init('en-US', 'Global', { patchJsMedia: true });
await client.join(topic, signature, userName, password);

// CRITICAL: getMediaStream() ONLY works AFTER join()
const stream = client.getMediaStream();
await stream.startVideo();
await stream.startAudio();
```

Here the client is created, initialized and joined to the session, and only after the awaited `join()` finishes does the code request the media stream.